**Question:** Claude asked for three tools in one response. I assumed I send three separate messages back, one per result?

**Answer:** The Claude Cookbook's baseline agent loop for the Claude API sends one. All results go in a single user message, in the order the tools were called, and each `tool_result` block points to its call through `tool_use_id`. In Python, with `uses` holding the reply's `tool_use` blocks and `results` their outputs:

```python
blocks = [
    {"type": "tool_result", "tool_use_id": b.id, "content": r}
    | ({"is_error": True} if r.startswith("ERROR: ") else {})
    for b, r in zip(uses, results, strict=True)
]
history.append({"role": "user", "content": blocks})
```

A failed tool still gets a block, with `"is_error": True` added. The `"ERROR: "` prefix is how this example detects failures from its simulated tools.